**Q: Who actually runs Claude Managed Agents when I go through Amazon Bedrock, and where do the tools execute?**

AWS operates the service in that case. When you use Claude Managed Agents (beta) through Amazon Bedrock, the agent's built-in tools run in one of two places: your own AWS account or your own machine. To configure this, follow AWS's documentation.

Take care not to confuse Amazon Bedrock with Claude Platform on AWS. The names are similar, but the operator differs: Anthropic operates Claude Managed Agents on Claude Platform on AWS, while AWS operates it on Amazon Bedrock. Confirm which of the two you are using before you look for setup steps.